A production lead at a magazine is writing an onboarding note for new layout staff. She wants it to state exactly which actions Claude has available when it is connected to the team's design app.

The Affinity MCP server, which links Claude to the Affinity by Canva desktop app, provides eleven tools according to its Claude marketplace listing:

```
execute_script
render_spread
render_selection
list_sdk_documentation
read_sdk_documentation_topic
search_sdk_hints
list_library_scripts
read_library_script
save_script_to_library
add_sdk_hint
report_sdk_issue
```

Four of the names refer to scripts, two begin with `render`, and five contain `sdk`, short for software development kit. Her note should also say that the server runs locally on each device and is only active when Claude desktop and Affinity are both running.